Three engineers are missing from a telecom vendor's onboarding library, which collects Claude Code transcripts as worked examples for new hires. All three use Claude Code daily. One signs in with a developer key created in Claude Console, and the other two run the tool through a cloud platform.

The library pulls transcripts from the Compliance API on Claude Platform, whose session endpoints serve Claude Enterprise data only. Claude Code usage is excluded when it is authenticated with a Claude Console Developer API key, and also when it runs through any cloud platform. The collector has no bug here, because those sessions are outside the API's coverage.

A third exclusion is worth checking for other gaps. Claude Code cloud sessions, which run on cloud infrastructure, are returned by the remote session endpoints only when they belong to a project in the new projects experience.